**PHP's `array` type says nothing about its elements. How does the Claude PHP SDK learn that my list holds order lines?**

You declare the element class. For structured outputs, the SDK adds an `items` schema (the part describing each element) only when the elements are a nested `StructuredOutputModel`. Declare it with `#[Constrained(itemClass: MyModel::class)]` or a `/** @var MyModel[] */` docblock.

```php
use Anthropic\Lib\Attributes\Constrained;
use Anthropic\Lib\Concerns\StructuredOutputModelTrait;
use Anthropic\Lib\Contracts\StructuredOutputModel;

class OrderLine implements StructuredOutputModel { use StructuredOutputModelTrait; public string $sku; }

class Order implements StructuredOutputModel
{
    use StructuredOutputModelTrait;

    #[Constrained(itemClass: OrderLine::class)]
    public array $lines;

    /** @var OrderLine[] */
    public array $returns;

    /** @var int[] */
    public array $quantities;
}
```

Both `$lines` and `$returns` get an `items` schema. `$quantities` doesn't, because arrays of scalars such as `int[]` and `string[]` emit an unconstrained `{"type":"array"}`.